After a nonprofit launches two new programs, its finance lead finds that the financial model in Cube has no way to break figures down by program and no calculation for the ratio her director keeps requesting. The model needs new pieces.

The Cube MCP server, offered through the Cube Software listing in the Claude marketplace, lets Claude extend a customer's Cube model by creating formulas, dimensions and tags. A dimension is a category for organizing numbers; the listing's examples include Department, Entity and Product. The tools for this work include:

```
create_formula
create_dimension
create_tag
```

She can ask Claude to create a dimension for the program breakdown and a formula for the ratio. According to the listing, every change uses the definitions, models and numbers that her team already trusts, and her Cube permissions are enforced on every request.